A company selling a meeting-minutes tool has decided to move it to a newer Claude model. The developer changed the model name, ran the existing tests and now wants to tune the prompts until the scores look right on the new model.

Hill-climbing suits this job: the `/claude-api hillclimb` flow runs a fixed eval, reads the failures, changes something and runs again. When the reason for it is a model migration, meaning a move to a newer Claude model with prompts tuned for it, one extra requirement applies. The proposed changes should account for the new model's breaking changes and behavioral shifts, so migration guidance for the target model is read alongside the loop. The developer should therefore say at the start that this is a migration. The usual prerequisite still holds: a runnable eval script and a baseline number.